The owner of a secondhand bookshop wants a Ruby script that turns a title into a short shelf blurb, and his developer needs the smallest working call to Claude. In the Anthropic Ruby SDK (Ruby 3.2.0+), that call is `messages.create`, which takes `max_tokens`, `messages`, and `model`.

```ruby
anthropic = Anthropic::Client.new

message = anthropic.messages.create(
  max_tokens: 1024,
  messages: [{role: "user", content: "Write a shelf blurb for Moby-Dick"}],
  model: Anthropic::Model::CLAUDE_OPUS_5_6
)

message.content.each do |block|
  puts block.text if block.type == :text
end
```

The reply's `content` is a collection of blocks, each with a `type`. To get the words, iterate over it and print `block.text` for blocks whose type equals the symbol `:text`.

The model can be named in two ways. The constant `Anthropic::Model::CLAUDE_OPUS_5_6` works, and so does a symbol, as in `model: :"claude-opus-5-6"`.